`cma-server` is both the Helm release name and the namespace in the command that upgrades the self-hosted Claude Managed Agents server on Kubernetes. Run it from the top directory of the new release's archive, where your copied server values file, `cma-server-values.yaml`, sits:

```bash
helm upgrade cma-server kubernetes/server/chart --namespace cma-server -f cma-server-values.yaml --wait
```

Autoscaling is the exception to know about. In that setup this usual command doesn't start servers that were stopped, and you follow the separate two-step procedure for autoscaled servers to start them.